**Reading which guardrail policy fired, and on which side**

To tell whether an Amazon Bedrock guardrail filter fired on input or output in the Claude apps gateway, read `filters[].side`. The policy and list, for example `sensitiveInformationPolicy.piiEntities` or `contentPolicy.filters`, is in `filters[].policy`, and the guardrail's ID is in `filters[].guardrail`. Extra details such as `action`, `name`, `type`, `confidence`, `filterStrength`, `score`, and `threshold` may appear too. If AWS sends no filter detail, `filters` is empty. Alongside it sit `request_id`, `sub`, `email`, `upstream`, and a top-level `action` such as `INTERVENED`. All of these belong to the `guardrail.trace` audit event, which needs `guardrail_trace: true` and Claude Code v2.1.314 or later on the gateway server.